Fixing a server name such as `localhost:8080` that Claude Sonnet 5.6 rejected through the MCP connector touches up to three places. Rename it in `mcp_servers` and in `tools`. If the conversation is already underway, also change `server_name` in every `mcp_tool_use` block you send back. That last step alters history, which returns errors by default on this model. For the rest of the conversation, send the `thinking-binding-controls-2026-08-01` beta header and have the API drop the failing thinking blocks, at the possible cost of more output tokens:

```json
"thinking": {
  "type": "adaptive",
  "block_binding": { "prefix_mismatch_behavior": "drop_block" }
}
```